A developer planning an iOS app on the Zoom Meeting SDK can compare the idea against three outlined cases: a telehealth client app where users join as attendees, an internal host app that starts meetings as host, and a branded custom in-meeting experience with its own UI modules. These three make up the iOS High-Level Scenarios file of the Meeting SDK skill, part of the partner-built Zoom plugin in Anthropic's knowledge-work-plugins repository on GitHub.